An online ticketing company on Claude Enterprise is rewriting its back office from PHP to Go, and the job that reads employees' Claude caps must move too. Pasting `$client->beta->organization->spendLimits` into Go gets nowhere, so the developer needs the equivalent name.

The Spend Limits API, for Claude Enterprise organizations only, sits under the beta organization namespace in each SDK, spelled in that language's style:

| Language | Accessor |
| --- | --- |
| PHP | `$client->beta->organization->spendLimits` |
| Go, C# | `client.Beta.Organization.SpendLimits` |
| Java | `client.beta().organization().spendLimits()` |
| Rust | `client.beta().organization().spend_limits()` |
| TypeScript | `client.beta.organization.spendLimits` |
| Python | `client.beta.organization.spend_limits` |

The Go port therefore uses `client.Beta.Organization.SpendLimits`. While both versions coexist, the `ant` CLI reaches the same endpoints under `ant beta:organization:spend-limits`. Whichever client is used, the calls need an Enterprise Admin API key.